**Removing a member from a Claude Team plan: billing effect**

Removing a member from a Claude Team plan does not trigger an immediate credit or refund. The seat stays with the plan and becomes available to assign to another member. Lowering the bill takes a separate step, reducing the plan's total seat allocation, which an Owner or Primary Owner can do and which takes effect at the next renewal.